About 60% accuracy was what machine learning achieved in protein structure prediction twenty-five years before Anthropic's Q&A with the Garvan Institute of Medical Research, in the recollection of one scientist who worked on the problem then. By the time of the interview, she said, "you can actually predict protein structure using machine learning without doing an experiment," because the models had improved so much. That scientist was Sarah Kummerfeld, Garvan's Chief Scientific Officer.